**Hand-rolling HTTP calls to Claude on Google's Agent Platform. I assumed the model goes in the body and the version in a header, like the regular Claude API. Correct?**

No, both items move. Claude Models on Google Cloud (Google managed) exposes Agent Platform prediction endpoints, not Claude API endpoints, and its request format differs from the Claude API in two places. First, `model` is part of the URL, whose path contains `.../publishers/anthropic/models/{model}`. Second, the version is sent as `anthropic_version`, with an underscore, inside the request body. The layout you described, `model` in the body plus an `anthropic-version` header, is what the Claude API and Claude Models on Google Cloud (Anthropic managed) use.